**How do I decide between on-demand and threshold compaction?**

*I'm designing an agent service on the Claude API and want concrete criteria for picking a compaction mode.*

Both beta modes replace older turns with a summary that Claude writes on the server. Pick compaction on demand, where you request the summary yourself, if any of these describes your application:

- It needs to control when compaction occurs.
- It can't pause while a summary is being written.
- It must keep recent turns along with their thinking.

Compaction at a token threshold fits when you want the Claude API to manage context inside ordinary requests, compacting once input tokens reach a trigger you set. As a general rule, use the on-demand kind wherever it is available.